An organization on a Claude Team or Enterprise plan that doesn't want desktop extensions left open in the Claude Desktop app has to take action, since open is their default state. That state lasts for as long as one control stays off. The control to turn on is the allowlist for desktop extensions.